**Accepting an edit by saving it in VS Code**

A VS Code user can accept an edit from Claude Code by saving it, with no prior click inside it. The Accept and Reject icons also appear immediately beside a Claude tab. Both behaviors came with Claude Code 2.1.337 on December 4, 2026, and both concern the extension's proposed diffs, where Claude's edit is shown for acceptance or rejection.